Halfway through the month, a finance partner notices that the LinkedIn advertising line is running ahead of plan. She wants to understand the spending before talking to the marketing team, and she has no wish to touch the campaigns or receive a rosy projection. The `linkedin-ads-budget-bidding` skill, part of the LinkedIn Ads Optimizer – Automations.app plugin for Claude, is described as reviewing LinkedIn Ads budgets, pacing, bid strategy, frequency and cost tradeoffs. Pacing bears most directly on her question, and the other four topics widen the review. Automations.app attaches two limits to the skill: it works "without changing spend or forecasting unsupported outcomes." Any change to the budget stays a decision for her and the marketing team, made outside the plugin.